**What each domain list means on a `configs` entry**

`allowed_domains` names the only hosts a web tool can reach, and `blocked_domains` names hosts it can never reach. In Claude Managed Agents (beta header `managed-agents-2026-04-01`), a `web_search` or `web_fetch` entry in the agent toolset's `configs` takes one of the two. The list binds just the tool whose entry carries it, so the tools may be restricted differently, as in these Python entries:

```python
"configs": [
    {"name": "web_search", "blocked_domains": ["ads.example.com"]},
    {"name": "web_fetch", "allowed_domains": ["docs.example.com"]},
]
```